A freelancer is wiring a restaurant chain's inventory system to an autonomous agent. The system's scripting layer can only send plain HTTP requests, so no SDK is involved, and the freelancer needs to know what each request must carry beyond credentials.

Claude Managed Agents, Anthropic's pre-built agent harness, is in beta, and each request to one of its endpoints needs a beta header. The value is `managed-agents-2026-04-01`. In raw HTTP it is sent like this:

```
anthropic-beta: managed-agents-2026-04-01
```

The SDK and the `ant` CLI set this header automatically, so only hand-built requests such as the freelancer's must add it. One exception applies: when the documentation for the particular feature being called gives other header instructions, those instructions take priority. No application is needed to join the beta for use with cloud or self-hosted sandboxes.